Priya builds a tool for a logistics firm that reads small numbers off scanned shipping forms. She lets the `tool_runner` helper in Anthropic's Python SDK drive the exchange between Claude and her zoom tool, which crops an image region and magnifies it. Now she wants to decide for herself what happens when a turn ends oddly.

The Claude Cookbook's zoom tool notebook (published November 22, 2025) calls `tool_runner` a convenience. Everything it does can be written out with plain `client.messages.create` calls to the Messages API. In a hand-written loop Priya controls four edge cases:

- executing tool calls whenever they appear, even on a turn that hit the token cap
- resuming turns that the server paused
- giving the model one plain turn to answer when a capped turn produced neither a tool call nor text
- dispatching tool names explicitly, with an error result for unknown names